Hana administers Claude for a publishing group. Editors use a Team plan organization, a few developers use a Claude Console organization, and both are connected to the same "parent org." Her draft plan puts everyone into one large group in the company's login system, and she wonders whether that is wise before making company logins mandatory.

For single sign-on (SSO) with more than one Claude or Console organization under one parent, Anthropic suggests considering a unique group in the Identity Provider (IdP) for each organization. Hana could create one IdP Group for the Team organization and another for Console.

The related feature is group mappings, covered in the guide "Set up JIT or SCIM provisioning," which helps control which users are provisioned to each organization. Correct assignment matters because enforcing SSO might block users who aren't properly assigned to the Anthropic app in the IdP.